A public aquarium runs its feeding-schedule agent's scripts on a server in the building. Tank readings come from an MCP server on the same internal network, and the developer is weighing how to connect the two.

In Claude Managed Agents (beta), a session on a self-hosted sandbox, where your own worker process executes tool calls, can use either public MCP servers or tunneled ones. An MCP tunnel controls how Anthropic reaches MCP servers in your network.

That gives the aquarium two routes to its internal server. Pairing the self-hosted sandbox with an MCP tunnel is the choice when execution and tool access should both stay inside your boundary. If the developer would rather not set up a tunnel, he can wrap the MCP server as custom tools and have his worker serve them.